Timing of publication stays with the developer: after a plugin has been approved for the Claude directory, the person who submitted it chooses when to publish. To see where the review stands and which changes are recommended, the developer looks in the same place the plugin was submitted, which is Anthropic's submission portal for developers on paid Claude plans.